A homemade script at a kitchen-design software firm scans git history and guesses which commits Claude Code produced. It is often wrong, and it knows nothing about rejected suggestions or spending.

The Claude Code Analytics API, on the Claude API, reports these things directly as daily aggregated metrics, in three groups:

- **Productivity:** sessions, lines of code added and removed, commits, and pull requests created using Claude Code
- **Tool usage:** acceptance and rejection rates for the Edit, MultiEdit, Write and NotebookEdit tools
- **Tokens and cost:** token usage and costs broken down by Claude model

The cost figures are estimates, so the firm's report should label them that way. Replacing the script means calling `/v1/organizations/usage_report/claude_code` with Admin API credentials and a `starting_at` date, which names the one day being reported.